A Business Associate Agreement (BAA) with Anthropic doesn't alter who gets Enterprise Frontier Safeguards (EFS, in beta) by accepting the terms on Claude Platform. Acceptance gives access only to organizations that don't process protected health information (PHI), with or without a BAA. A BAA also affects two other platforms: with one, EFS is not currently available on Amazon Bedrock or on Claude Models on Google Cloud (Google managed).